**Does `order="asc"` put the earliest Claude Academy sign-ups at the top?**

*I assumed the first row would be whoever started a course first. My Python call:*

```python
client.organization.academy.enrollments.list(
    order_by="updated_at", order="asc", limit=1000
)
```

Not with that `order_by`. You're sorting on `updated_at`, so the Admin API returns first the enrollment (a member's record in a course) that changed longest ago, and the more recently changed ones come later. Someone who began a course long ago but finished it yesterday can sit near the end.

This order is useful for sync jobs: the next run can start at the last enrollment you read and fetch what changed from there. The call needs a Claude Enterprise organization without HIPAA readiness enabled and a `read:academy` Enterprise Admin API key.